While sketching an adapter layer for a legal-style contract-template editor sold to freelancers, an architect draws six boxes, one per way of reaching Claude, and pencils in a translation table for experimental feature names.

The table can be erased. A beta's name is identical on every platform that accepts it, and all six of these take it in the `anthropic-beta` header:

- Claude API
- Claude in Microsoft Foundry
- Claude Platform on AWS
- Claude in Amazon Bedrock (`bedrock-mantle` endpoints)
- Claude Models on Google Cloud (Anthropic managed)
- Claude Models on Google Cloud (Google managed)

What the adapter does need is a record of availability, because not every platform accepts every beta. Several betas should share one comma-separated header, since the Google managed platform reads only one. Amazon Bedrock's InvokeModel API is different: it reads names from an `anthropic_beta` array in the request body.